Rate limiting or overload on the model meant to take over can leave a Claude API caller with a refusal despite server-side fallback (the beta feature that retries refusals on a different model). Raising the rate limits for that model is one remedy, and addressing the request to it yourself is the other. To learn which model was affected, check the refused response: its name appears in `recommended_model`.